**How do I find out when someone joins or turns on their camera in the Zoom Video SDK for Web? Is there a different listener per feature?**

There is one mechanism: every event is subscribed through `client.on()`, with a callback that receives a payload. Session events are `connection-change`, `user-added`, `user-removed` and `user-updated`. Video events are `peer-video-state-change`, `video-active-change` and `video-capturing-change`. Subscriptions look the same whichever event you pick:

```javascript
client.on('user-added', (payload) => { ... });
client.on('peer-video-state-change', (payload) => { ... });
```

Swap in any other event name from those lists and the call keeps that shape.